**How do I permit only certain HTTP methods to a host in Claude Tag?**

*I want Claude to send just `GET` and `HEAD` to one host. Do I block the rest, or is there a cleaner way?*

Use an allow entry that names the host and lists the methods you want. With the Claude Tag API (beta, Claude Enterprise organizations only), the domain entry looks like this:

```json
{
  "match": {
    "hosts": ["example.com"],
    "methods": ["GET", "HEAD"]
  },
  "action": {"type": "allow"}
}
```

Check what else matches that host, though. Methods you left off the list still go through if a credential or another allow entry matches them. A block entry with a method list has its own gap: it stops only the listed methods, so one such as `PROPFIND` isn't covered.